**I'm on the IT side at a law firm. Does Anthropic's legal guide have anything for people like me, or is it all aimed at lawyers?**

It has material for you. Anthropic's deployment guide for the legal industry, introduced on May 15, 2026, answers the questions that CIOs and IT leaders ask when Claude is being deployed. Five topics are named: hosting, retention, privilege protection, SSO (single sign-on), and audit. These answers sit in the same guide as the product matrix for Chat, Claude Cowork, the Claude Microsoft 365 add-ins, and Claude Platform, and the three-phase adoption plan, so technology leaders and legal leaders can work from one document.